**Q: A colleague told me that if our firm is on the Enterprise Plan, what our lawyers type into Claude.ai or Claude Cowork isn't used to train Claude. Did she get that right?**

She did. The FAQ for CIOs and IT leaders in Anthropic's Claude for legal adoption roadmap answers the question "Is our data used to train Claude's models?" with a plain no. Anthropic says it does not train on inputs or outputs from Enterprise Plan accounts using Claude.ai (web and desktop chat) or Claude Cowork (the desktop application).

The statement covers both directions of the exchange: the inputs that your lawyers submit and the outputs that Claude returns. As worded, that particular answer is about Enterprise Plan accounts on those two products.